**Listing a hosted server in the MCP Registry**

Tomás built a Model Context Protocol (MCP) server for restaurant bookings. It runs on his own infrastructure, and he has been emailing its address to each customer. He would like it listed so that people connect to it over the network.

The MCP Registry, currently in preview, supports this kind of remote server through the `remotes` property in `server.json`, the file that describes a server. `remotes` is an array, and every entry has a `type` naming the transport and a `url` giving the endpoint:

```json
"remotes": [
  {
    "type": "streamable-http",
    "url": "https://bookings.example.com/mcp"
  }
]
```

One requirement is firm: a remote server MUST be publicly accessible at the URL it specifies. Tomás's test copy, reachable only inside his office network, does not qualify, so he lists the public address.